Before a Zoom user can click "Allow", the app has to send that user to `https://zoom.us/oauth/authorize` with `response_type=code`, a `client_id` read from `ZOOM_CLIENT_ID`, a `redirect_uri` read from `ZOOM_REDIRECT_URL`, and a random `state`. In the partner-built Zoom plugin's OAuth flows guide (Anthropic's knowledge-work-plugins repository), an Express route named `/auth` does this as the first implementation step of User Authorization OAuth.

```javascript
app.get('/auth', (req, res) => {
  const state = crypto.randomBytes(16).toString('hex');
  req.session.oauthState = state; // Store for verification

  const authURL = new URL('https://zoom.us/oauth/authorize');
  authURL.searchParams.set('response_type', 'code');
  authURL.searchParams.set('client_id', process.env.ZOOM_CLIENT_ID);
  authURL.searchParams.set('redirect_uri', process.env.ZOOM_REDIRECT_URL);
  authURL.searchParams.set('state', state);

  res.redirect(authURL.toString());
});
```